**Q: What's so important about a `workspace` field in a log line? I was told to look for it before enabling workload authorization grants.**

It tells you whether the standard setup steps for workload authorization grants (beta) fit your self-hosted Claude Managed Agents server. List agents through the API, then find that call's `/v1/agents` `request` line in a server's `info`-level log. There are three outcomes:

- **Status `200`, no `workspace` field:** carry on.
- **Line missing, or a different status:** correct the call or the log level and repeat the check.
- **`workspace` field present:** stop, because the steps can open other hosts. The documentation in your release's archive has rules for `config.mcp.allowed_hostnames` that apply to this case.